Quantium, a data analytics and AI consulting company, built an AI system to help write business proposals and bid responses as part of its adoption of Claude. Anthropic's case study on Quantium reports that the system cut the work time by up to 90%. It is given as an example of how AI changed the way Quantium's team members handle complex documentation.